Crossword Puzzle Maker is a Claude marketplace plugin from Pagespool that produces crosswords to print. Pagespool's listing names three occasions for it, saying, "It works for lessons, birthdays and languages you learn." In each case the user asks Claude for a crossword and gets a printable sheet with the grid, the clues and the answers.